**Where to test a self-hosted Agent Proxy's key and API access**

Checking from the wrong machine is a frequent mistake with the self-hosted Agent Proxy in Claude Code. Run any check of the Agent Proxy key or the Anthropic API on the machine that hosts the proxy, rather than on your personal computer. An environment may accept only certain outbound addresses, for example the proxy's and an orchestrator's, and the setting behind that limit is `allowed_source_cidrs`. If another address needs access, ask the organization admin responsible for the list or contact your Anthropic account team.